The per-case eval auditor, a model call that reviews one case of an eval suite, returns its verdict as structured JSON:

```
{"case_id": "...", "flags": {"ambiguous": {"flagged": bool, "reason": "..."}, ...}, "overall": "ok" | "review" | "broken"}
```

Each entry in `flags` pairs a boolean `flagged` with a `reason`, and `overall` takes one of three values: `ok`, `review` or `broken`. Once the verdicts are collected, cluster them by flag type and surface the top issues together with example case IDs.